A continuous-improvement engineer attaches her plant's floor plan and asks Claude to show yesterday's machine figures where each machine sits. She is using `daily-production-report`, a skill in Claude for Manufacturing, a reference plugin in `anthropics/claude-plugins-official` that is not actively maintained.

Attaching a plan, or asking for a floor view when none is on file, triggers the setup turn of Step 9a, the floor view. The skill tells Claude to read `reference/floor-schematic.md` first. Claude states the count first, then proposes each match with both spellings shown verbatim. It lists what did not match on either side and asks for a yes per area.

Setup takes two turns. Turn 1 shows the proposal and turn 2 saves it, and the save happens only with a name or role that she typed herself.